The same profane comment can get two different outcomes under one moderation policy: removal if it is a news comment, and a flag for moderator review if it is posted in a forum. A link, likewise, is flagged for review before publication when a new account posts it. In both cases the decision needs context (the place of posting or the kind of account) in addition to the content. These rules are clauses 1.2 and 3.2 of the sample Northwind Media community content policy in the content moderation recipe of Anthropic's claude-cookbooks GitHub repository.